Deleting is what removes the transcript of a session in Claude Managed Agents (beta): sessions are stateful resources, and their transcripts remain until you take that step. As for retention eligibility, only self-hosted Managed Agents under Legacy ZDR qualify. Outside that one case, Claude Managed Agents is not eligible for Zero Data Retention, abbreviated ZDR.